**Seats on the Billing page**

The **Seats** area of the Claude for government Billing page shows the seats allocated to the organization. Changing those allocations is up to whoever manages the billing account, the funding pool that pays for one or more organizations in the tenant. If the tenant administrators manage the account, the organization asks a tenant administrator for the change.